Suppose you build a travel price tracker on the Claude API. Claude looks up fares on the web, and you would like it to run small scripts to compare and total the numbers. You have held off because you expect a separate charge for running that code.

Since February 17, 2026, code execution on the Claude API is free when it is used with the web search tool or the web fetch tool. Code execution runs in a sandbox, and it improves model capability and token efficiency, so pairing it with web lookups suits this tracker.

The condition matters. The free treatment applies when code execution is used alongside web search or web fetch. If another part of your product uses code execution standalone, for example crunching a spreadsheet with no web tool involved, that usage has its own pricing.